An enablement lead at a software company sees that a Claude plugin was invoked hundreds of times yesterday, but he cannot tell whether that was forty people or two enthusiasts. He wants to invite the heaviest users to run a lunch session.

The `group_by[]` parameter of the Claude API endpoint `GET /v1/organizations/analytics/plugins` breaks usage out per member:

```
GET /v1/organizations/analytics/plugins?date=2026-04-14&group_by[]=user_id
```

The supported dimensions are `product` (the product surface), `rbac_group_id` (the RBAC group) and `user_id` (the member). An unsupported dimension returns 400, and the parameter accepts at most 100 entries. Each grouped row carries the requested dimension values as additional fields, so here every row includes its `user_id`. Grouped results paginate like ungrouped ones through `next_page`. The API key must have the `read:analytics` scope.